`terraform import` works with the `anthropic_beta_skill` resource of the Anthropic Terraform provider. It brings an existing Claude skill, a directory of files with `SKILL.md` at its root, into the resource by the skill's ID. In the command below, `example_beta_skill` is the resource's local name and `<skill_id>` stands for the ID of the skill.

```shell
terraform import anthropic_beta_skill.example_beta_skill '<skill_id>'
```